An extra 974 input tokens in a request to a Claude 4.7 or later model, or to Claude Mythos Preview, is the overhead of including Claude's text editor tool. For Claude 4.6 and earlier models the same overhead is smaller, at 745 input tokens. Pricing otherwise works as it does for other tools used with Claude: input and output tokens are charged at the selected model's normal rates. Both figures belong to the tool version named `text_editor_20250728`.